A team that wants different attribution lines on commits and pull requests made with Claude Code, or no such lines at all, uses the `attribution` setting. A team that wants to drop the commit and pull request instructions built into Claude Code has a separate switch: `includeGitInstructions`, with the value `false`. The first targets the attribution text, and the second targets the built-in instructions.